When Claude recommends Claude Code hooks for a project, it needs a way to get from the files it finds to a concrete suggestion. The claude-code-setup plugin (repository anthropics/claude-plugins-official) supplies that mapping through its claude-automation-recommender skill, in a file named `references/hooks-patterns.md`. The list covers common patterns only, so a project built on an unlisted tool or framework is handled differently: Claude is instructed to search the web for hooks that fit it.